**Q: I changed our model ID from `claude-fable-5-1` to `claude-fable-5-2` and figured that was the whole upgrade. My teammate says there's more to look at. Is she right?**

She is. Five items need review once the ID points at Claude Fable 5.2:

1. **History edits:** if your code assembles `messages` itself, run the migration guide's prefix check test.
2. **Model switches:** most models can't read Claude Fable 5.2's thinking blocks, so check routers and fallbacks.
3. **Computer use:** outside Amazon Bedrock, replace `computer_20251124` with `computer_toolset_20260801`.
4. **Advisor:** with the advisor tool and Claude Fable 5.2 as executor, set the advisor's `model` to `claude-fable-5-2` or `claude-mythos-5-2`.
5. **Evals:** rerun them, with an effort sweep beginning at the default, `high`.